A `404` from creating an enrollment link for a user profile on Claude Platform, when the user profile ID is right, points to two checks. The vendor confirms that it accepted the Platform Zero Data Retention terms and that the organization is set to **Customer use** in the Verification Portal. Access can take a few minutes, and if the error continues, the vendor asks its account team. Enrollment links let the vendor's customers apply to Anthropic for zero data retention (ZDR).